A research engineer writes a short list of commands Claude Code may run without asking. Then she notices it running other commands unprompted, ones she never listed but her company did.

Nothing is broken. The key she set, `permissions.allow`, is a list, and Claude Code merges it across scopes. Entries from user, project, local and managed settings are combined, so her organization's allow rules stay active next to her own and her list doesn't replace theirs.

One managed key changes the picture from the other side. When an organization sets `allowManagedPermissionRulesOnly`, it limits which of a person's own rules apply. If she later finds that rules she wrote have stopped taking effect, she can ask her administrator whether that key has been set.